Gating the consult means deciding when the executor in a Claude advisor setup should call its advisor. The executor is the cheaper model that runs the loop, and the advisor is the frontier model it consults on hard decisions. Doing this well requires a cheap signal that marks the cases worth escalating. Handing the choice to the executor does not solve the problem: recognizing a hard case demands the very judgment that the executor is missing.